**Carrying unfinished work across a context boundary with Claude Fable 5.1**

When a long agent session is compacted by client code, a summary stands in for the transcript and a new context window picks up the job. The last three of the six items in the recommended Claude Fable 5.1 summarization prompt describe where the job stands:

```text
(4) exactly where things stand now — what has been covered, settled, or completed so far; (5) anything still open, unresolved, promised, or expected to happen next; (6) specific details that would be hard to reconstruct — names, numbers, dates, exact wording, links or references — kept exactly.
```

Take a data-cleaning job covering 40 files. Item 4 records that files 1 through 27 are done. Item 5 records that 13 remain and that a final report was promised. Item 6 preserves the output path and the column names character for character. Spelling these out works because Claude Fable 5.1 responds well to explicit retention instructions. Server-side compaction already includes that kind of direction.

A summary lists promises, and the system prompt asks the model to fulfill them. The autonomy block, which starts "You are operating autonomously.", tells Claude Fable 5.1 to review its last paragraph before ending a turn and to carry out any plan or promise there with tool calls, including retrying after errors and gathering missing information itself. It also settles whether session length justifies stopping:

```text
Do not stop because the context or session is long. End your turn only when the task is complete or you are blocked on input only the user can provide.
```

Its companion block, headed "# Delivering work", adds that a decided step is "something to run, not to announce."